One shared executor library at a point-of-sale vendor already drives desktop apps through the computer use tool. The team is adding web checkout tests with the browser use tool (`browser_toolset_20260801`) and asks how much of the multi-call handling can stay.

Most of it can. The contract for batch actions, turns that hold several calls, carries over, including the rule that the next `user` message has one `tool_result` for every `tool_use`. Two parts differ and need browser-specific code:

- **Halt text.** Calls skipped after a failure get `is_error: true` and exactly `Not executed: an earlier action in this turn failed.`
- **Successful content.** `new_tab`, `switch_tab`, `close_tab`, and `list_tabs` return exactly one `browser_state` block, while other members may add that block to their text or image.

For where cache breakpoints inside a batch take effect, the `cache_control` entry among the computer use tool's parameters is the definition.